**Reviewer wants `digest` on every mirrored tunnel image. Correct?**

*My pull request points the Claude Enterprise MCP tunnel stack's Helm values at our private registry with `repository` alone. A reviewer says that I forgot `digest`.*

For images that you copied from the release, your version is the right one. Under `gateway.image` and `tunnel.client.image`, set only `repository`; with `digest` left unset, the chart's own digests apply. This goes together with copying the release by digest, using a tool such as `crane copy` that keeps the digest.

Your reviewer is right in one case. Images that you built for a forward proxy, by adding the forward proxy's CA to them, need `digest` set alongside `repository`.